**Can I stop a vaulted key from being sent to the wrong domain?**

*Claude Managed Agents, environment-variable credential in a vault. Any way to pin the key to one host?*

Yes. The `networking` field inside the credential's `auth` object decides which outbound hosts the secret can be substituted for. Substitution means swapping the sandbox's placeholder for the real value as a request leaves. To pin it, list the hosts:

```json
"networking": { "type": "limited", "allowed_hosts": ["api.notion.com"] }
```

When you can't enumerate the domains in advance, the alternative is:

```json
"networking": { "type": "unrestricted" }
```

Choose `limited` whenever you can. It is strongly recommended for `environment_variable` credentials because it prevents the key from ever being sent to unauthorized hosts.